Rania runs backend work at a logistics company and wants Claude to fix a bug on cloud infrastructure while she attends meetings. She has never set anything up for this and wonders whether she must first build a cloud environment for it.

In most cases she doesn't. Claude Code cloud sessions run Claude Code on cloud infrastructure, and their features create a default cloud environment automatically for anyone who doesn't have one. Cloud sessions are available on Pro, Max, Ultra, and Team plans, and for Enterprise users whose seat includes Claude Code.

One exception matters for Rania. If her organization has turned off personal environments, the automatic default isn't her route. She then has to choose an organization-shared environment or a self-hosted environment, where the clone and everything after it run on her organization's own runners.